Daily Chat and Cowork unified counts in the Claude Enterprise Analytics API are not exclusive of the chat or Cowork counts. Chat and Cowork unified brings Cowork's features into claude.ai chat, but some activity from its users, such as voice mode, can still be reported under chat or Cowork, which places one user in both counts for a day. Activity can also split between products on the day a user starts it or has it turned off, and how it splits is not guaranteed.